# Reference Map: What the litigation-legal Commands Write

Many commands in the Litigation Counsel Plugin (`litigation-legal`), from Anthropic's anthropics/claude-for-legal repository, leave a file behind or change the log, `_log.yaml`. Below, `[slug]` is a placeholder for a short identifying name.

| Command | What it writes or changes |
|---|---|
| `/litigation-legal:cold-start-interview` | `~/.claude/plugins/config/claude-for-legal/litigation-legal/CLAUDE.md` |
| `/litigation-legal:matter-intake` | `matters/[slug]/`, plus an addition to `_log.yaml` |
| `/litigation-legal:matter-update [slug]` | A dated event in the matter's history and a refreshed `last_updated` in the log |
| `/litigation-legal:demand-draft [slug]` | A `.docx` letter and a post-send checklist |
| `/litigation-legal:legal-hold [slug] [--issue/--refresh/--release/--status]` | A `.docx` and an updated log |
| `/litigation-legal:oc-status` | Gmail drafts, or `oc-status/[YYYY-MM-DD]/[slug].md` |

**The house profile.** The cold-start interview is the plugin's first run. The `CLAUDE.md` file holds the house practice profile, which carries across every matter, and this configuration survives plugin updates.

**Closed matters.** Running `/litigation-legal:matter-close [slug]` takes a matter out of the active portfolio by archiving it. The matter is retained and is not deleted.

**Demand letters.** Drafting works from context collected earlier by `/litigation-legal:demand-intake [title]`, which handles payment, breach, cease-and-desist, employment separation and preservation letters. The draft command also runs an FRE 408 / privilege gate.

**Holds.** The four flags correspond to issuing, refreshing, releasing and reporting legal holds.

**Status emails.** The weekly requests to outside counsel (OC) cover the whole portfolio. They become Gmail drafts only when a Gmail MCP server is available and authenticated, and the markdown files are the fallback.